**Which prior `thinking` blocks stay in play**

Prior `thinking` blocks are the reasoning blocks that Claude produced in earlier assistant turns of a Claude API conversation. The Claude model that serves a request determines which of them are kept, and models differ on this point. The application's job stays the same for every model: it returns each assistant turn exactly as received. Editing or reordering a block, or dropping one from a run of blocks, causes a 400 `invalid_request_error`, and the offending block can sit in any assistant turn.